"iOS Versioning and Compatibility", the iOS versioning reference in the Zoom plugin's video-sdk skill (anthropics/knowledge-work-plugins repository), gives two pieces of upgrade advice for the Zoom Video SDK for iOS. On upgrade, it advises rechecking the Swift/ObjC bridge, which connects Swift code with Objective-C code, along with the framework embedding settings. When the move is between minor or major versions, it also advises auditing deprecated APIs from the iOS reference.